A veterinary reference publisher generates very long care handbooks with Claude. Some jobs end because they use up the output limit, some because they run too long on the server, and some come back with `pause_turn`. The backend engineer has been writing a separate recovery hack for each case.

Resumable Messages, in beta on the Claude API, covers all three. With the feature enabled, the API can pause the turn and return a resumption token when a response stops at `max_tokens`, at the server timeout, or with `pause_turn`. The client then sends the complete blocks back along with the token, and Claude carries on from the stopping point.

Enabling it takes the `anthropic-beta` value `resumption-2026-10-08` and `"resumption": {"type": "enabled"}`. If the client caps the duration of a whole request, that cap should be at least the server timeout. A token isn't guaranteed, particularly for short responses.